An organization's administrators can restrict which actions Claude takes in DrugBank, and writes happen when a user requests them, within that user's own DrugBank projects. Those writes cover creating and editing projects (pages made of data and note blocks) and building landscapes, through `build_landscape` or by calling the landscape builder agent with `run_agent`. These are the write features of the DrugBank connector for Claude.